Ben, a freelance developer, tidied up his list of sessions and then panicked, thinking he had erased a conversation containing a week of debugging notes.

He had not. Claude Code 2.1.323 changed the wording of `claude rm` and of the agents view so that both say a session is removed from the list, not deleted. The help for `claude rm` states that the conversation is kept, and that `claude --resume` lists it.

To find the conversation again, Ben runs:

```
claude --resume
```

The session he removed appears there, because taking it off the list with `claude rm` leaves the conversation in place.